**Long-running MCP tool calls in forks and subagents**

Tool calls that run for a long time reached more parts of Claude Code in version 2.1.347. Forks gained them, subagents in VS Code and Claude Desktop gained them, and so did both apps when used on Bedrock, Vertex and Foundry. Anthropic's name for these calls is MCP tasks, and the setting below switches them off.

```
CLAUDE_CODE_DISABLE_MCP_TASKS=1
```